**Q: How long does Claude keep my cached prompt around? And what values can go in the `type` field of `cache_control`?**

A: By default, a Claude prompt cache entry lives for 5 minutes. The alternative is the 1-hour duration, which you have to set yourself. As for `type`, only `ephemeral` is supported. This Python SDK request uses automatic caching (a top-level `cache_control`) with the default 5-minute lifetime:

```python
response = client.messages.create(
    model="claude-opus-5-6",
    max_tokens=1024,
    cache_control={"type": "ephemeral"},
    system=long_instructions,
    messages=[{"role": "user", "content": "Summarize chapter one."}],
)
```

Here `long_instructions` stands for your own text. The prompt must reach 512 tokens on Claude Opus 5.6 to be cached.